Tomás, a freelance web developer, keeps a notebook of the times Claude Code misread what he asked for, hoping to spot a pattern in his own habits. Token totals tell him nothing about that.

The `/insights` command in Claude Code does this analysis for him. It reports on how he works instead of how many tokens he has consumed. At the prompt he runs:

```text
/insights
```

Claude Code analyzes his recent sessions on that machine and writes an HTML report. The report covers what he works on, points of friction such as misunderstood requests or buggy code, and suggestions for using Claude Code more effectively. Its scope is local: sessions from other devices and from claude.ai aren't included, so work done on his second laptop won't appear in a report generated on the first.